A team that had standardized on Claude Sonnet 5.5, Claude Fable 5.1, or Claude Opus 5.5 could check one more Claude Platform feature off its compatibility list on October 1, 2026. All three models became supported that day in a feature that still carried research preview status. That feature was Dreams.